# Choosing a scope for an MCP server in Claude Code

An MCP (Model Context Protocol) server gives Claude Code access to an outside tool, database or API. Each server you add has an installation scope, which decides the projects it loads in and whether your team receives its configuration. There are three scopes: local, project and user. Administrators can also deploy or provide servers for every user through managed configuration.

**Should teammates get the same server?** Use project scope. Claude Code stores the definition in a `.mcp.json` file at the project's root directory, and the server loads only in that project. Once `.mcp.json` is checked into version control, everyone on the team has the same MCP tools and services.

**Do you want it in every project on your machine?** Use user scope. The definition goes into `~/.claude.json` and stays private to your user account.

```bash
claude mcp add --transport http hubspot --scope user https://mcp.hubspot.com/anthropic
```

**Is it for you alone, in one project?** Use local scope. It suits a personal development server, an experimental configuration, or a server whose credentials you don't want in version control. Local is what `claude mcp add` uses when you leave out `--scope`. The server loads only in the project where you added it, and Claude Code records it in `~/.claude.json` under that project's path.

| Scope | Projects it loads in | Team gets it | File |
| - | - | - | - |
| Local (default) | Current one | No | `~/.claude.json` |
| Project | Current one | Yes, through version control | `.mcp.json` in project root |
| User | All of yours | No | `~/.claude.json` |